An online tile store keeps square swatches in three sizes, and its developer estimates Claude usage with a rough pixels-per-token guess that never matches. The exact unit is the visual token, a 28×28-pixel patch of the image. An image costs `⌈width / 28⌉ × ⌈height / 28⌉` visual tokens, with each division rounded up separately. In Python:

```python
import math

def visual_tokens(width, height):
    return math.ceil(width / 28) * math.ceil(height / 28)

visual_tokens(200, 200)    # 64
visual_tokens(1000, 1000)  # 1296
visual_tokens(1092, 1092)  # 1521
```

These three sizes are not resized on either resolution tier, whether high-resolution (Claude 4.7 and later models) or standard (all other models), so the counts are the same on both. An image above a model's long-edge or visual-token limit is normally downscaled first, and the formula then applies to the reduced size.